Token use in a Claude Managed Agents (beta) workflow run comes from every agent the run involves, and a single run can involve many agents across its phases. For that reason, an agent configured with `"workflows": {"type": "enabled"}`, the dynamic workflows setting, should run in sessions that have a budget set. Cents are the unit for a Managed Agents budget amount: a $5 budget is written "500".